Kenji, a platform engineer, sends his coding assistant's traffic through the company's LLM gateway by pointing `ANTHROPIC_BASE_URL` at an internal host. He signs in with claude.ai and wants to continue a session from his phone on the bus. Claude Code's Remote Control is the feature for carrying a local session to another device, but it answers with "Remote Control is only available when using Claude via api.anthropic.com".

Remote Control requires the session to talk to the Anthropic API directly. When `ANTHROPIC_BASE_URL` points at any host other than `api.anthropic.com`, such as a gateway or proxy, that condition fails, and a claude.ai sign-in doesn't change it. Sessions on Amazon Bedrock, Google Cloud's Agent Platform, and Microsoft Foundry show the same error. With an eligible claude.ai login, Kenji can unset the variable the message names and restart the session.